Keeping a prompt cache valid across a long Claude API conversation depends partly on not swapping response schemas. Picture a support thread that first asks for a ticket category as JSON, then later asks for a summary with different fields. That second shape needs a new schema, and whatever prompt cache the thread had is invalidated by the switch. The field responsible is `output_config.format`, where JSON outputs (one of the two structured outputs features) take their schema.